**`client.organization().compliance_settings()`**

In the Anthropic Rust SDK, `client.organization().compliance_settings()` reads and changes an organization's compliance settings through two methods. `retrieve(ComplianceSettingRetrieveParams)` calls `GET /v1/organizations/compliance_settings`, and `update(ComplianceSettingUpdateParams)` calls `POST /v1/organizations/compliance_settings`. Awaiting either method returns `OrganizationComplianceSettings`. The endpoint path is the same for both and has no ID segment.

```rust
// get_params: ComplianceSettingRetrieveParams
client.organization().compliance_settings().retrieve(get_params).await;

// set_params: ComplianceSettingUpdateParams
client.organization().compliance_settings().update(set_params).await;
```